"I changed the settings and nothing happened," writes a developer on a theater surtitle tool. His Java code adjusts the server address and retry count for a rehearsal mode, ignores what the adjusting call returns, and goes on sending requests through the original variable.

The method involved is `withOptions()` in the Anthropic Java SDK. It takes a lambda over an options builder and can be called on any client or service. It never alters the object it is called on, so the new settings exist only on the returned value:

```java
AnthropicClient client = AnthropicOkHttpClient.fromEnv();

AnthropicClient clientWithOptions = client.withOptions(optionsBuilder -> {
    optionsBuilder.baseUrl("https://example.com");
    optionsBuilder.maxRetries(42);
});
```

Rehearsal requests must go through `clientWithOptions`. Live performances continue on `client` with its original base URL and retry setting, and both variables reuse the same connection and thread pools.